**Does deleting a Claude Tag session erase everything about it?**

*My understanding is that a successful delete wipes the transcript, whatever Claude remembered, and any pages it published.*

Only part of that is right. Once you delete a session through the Compliance API (a beta endpoint, on the Enterprise plan with the API enabled), the API no longer returns the session or its transcript. Some data about the session remains, though. The memory notes Claude saved survive the deletion, and so do artifacts, the pages the session published to claude.ai. Memory has separate controls: an Owner can delete files through **View memory files** where the workspace or channel page's **⋯** menu lists it, or you can tell Claude in the channel to forget an entry.